The TTL walk turns a log of request timestamps into an estimated Claude API prompt-cache hit rate when no usage data exists. TTL is the cache entry's time to live. Timestamps are sorted, and a request counts as a hit when its gap to the preceding request is <= TTL, because reads refresh the entry. In Python, with timestamps and TTL in seconds:

```python
def ttl_walk_hits(timestamps, ttl):
    ts = sorted(timestamps)
    return sum(1 for prev, cur in zip(ts, ts[1:]) if cur - prev <= ttl)
```